A file ID that begins with `local_` and continues with a random UUID tells a Claude for M365 administrator that the file remained in the add-in. Other IDs come from the Anthropic Files API, and a failed upload has no ID. The attribute to inspect in the OpenTelemetry collector is `file.upload.file_id`. Beside it, `file.upload.success` gives the result as a Boolean, `file.upload.mime_type` gives the type, and `file.upload.size_bytes` gives the size. All four belong to the per-file span called `file.upload`.